**Q: I'm converting instrument output to Allotrope format, and some of my numbers aren't direct readings. I worked them out from other measurements in the same run. Where are those supposed to live?**

They belong in `calculated-data-aggregate-document`. That is the rule in the field classification guide of the instrument-data-to-allotrope skill, part of the Bio-Research plugin in the anthropics/knowledge-work-plugins repository. The guide maps raw instrument output to the Allotrope Simple Model (ASM), and it sends any value computed from other measurements in the same analysis to that calculated-data document. It also asks for a `calculation-description` when possible, a short text stating how the value was derived. A viability figure, for instance, can carry the description "viable cells / total cells * 100".